Dropping the date suffix from a model ID does not keep Claude Opus 4.5 or Claude Sonnet 4.5 working past retirement on the Claude API. When searching code for IDs to migrate, look for both spellings. The November 30, 2026 retirement of `claude-sonnet-4-5-20250929` also covered `claude-sonnet-4-5`. Likewise, the January 22, 2027 retirement of `claude-opus-4-5-20251101` covers `claude-opus-4-5`.